**Ask an architect: "Why not run every coding agent at `max`?"**

*Our agents write code on several Claude models. I want to set `output_config.effort` to `max` everywhere and stop tuning. What is the harm?*

Effort is the Messages API setting for how many tokens Claude spends, and `max` is its top level. None of the recommended starting points for agentic coding is `max`. Claude Opus 4.7 starts at `xhigh`. Claude Sonnet 4.6 starts at `medium`. Claude Sonnet 5.5 starts at `medium` when the task is well specified and goes to `high` for harder or longer ones.

The case against `max` varies by model:

- **Claude Opus 4.7:** most workloads pay significantly more for a relatively small improvement, and some structured-output or less intelligence-sensitive tasks get overthought. Save it for frontier problems.
- **Claude Sonnet 5 and Claude Sonnet 4.6:** `max` is intended for tasks that demand the absolute highest capability, with token spending unconstrained. Claude Sonnet 5 offers `xhigh` for its hardest coding and agentic tasks, so look there first.
- **Claude Sonnet 5.5:** both `xhigh` and `max` need eval results showing better quality. A blanket change can also break requests. Any call that sends `thinking: {"type": "between_tools"}`, the mode that skips up-front thinking, returns a 400 error at those two levels and must move to adaptive thinking, the default.

Where a Claude Opus 4.7 job does earn `max` or `xhigh`, give it a large `max_tokens` so that it can think and act across subagents and tool calls. Begin at 64k tokens and tune from there.